**The `Secrets:` banner line and other MCP Inspector store reports**

The `Secrets:` line appears in the MCP Inspector web client's startup banner on every run, as one of the places where the active secret store is reported. On stderr, selecting a store produces a warning for any keychain fallback and a second warning if the file is unencrypted, loosely permissioned or unreadable. Inside the web client, the Client Settings, Server Settings and Add / Edit / Clone server dialogs carry a footer naming the store. That footer becomes a warning if the store is memory-only, unencrypted, loosely permissioned or unreadable.